The `/claude-api hillclimb` flow, for improving a Claude-powered app against a fixed eval, looks for an existing eval runner before anything new is built. The codebase is searched for a runner or wrapper for this eval that already persists the needed per-case fields: transcript, `model`, `usage` and grade. The eval is then run once, which confirms that it works and reveals the shape of its output. A recent results file, if one is handy, can take the place of that run.